**I'm starting a plain JavaScript project and want to call Claude. Is there an official package, or is it TypeScript only?**

One package covers both languages. The Anthropic TypeScript SDK is the library for reaching the Claude API from TypeScript code and from JavaScript code alike, so a project without a TypeScript build step can use it too. Add it from npm:

```bash
npm install @anthropic-ai/sdk
```

The package name is scoped, so type `@anthropic-ai/sdk` in full. If you later convert the project to TypeScript, check your compiler version first: the Anthropic TypeScript SDK supports TypeScript 5.0 and newer releases, which means a 4.x compiler falls outside the supported range.